A travel planner app asks Claude for a week-long itinerary as schema-shaped JSON. The developer measured a typical itinerary and set the output limit just above that size, yet replies keep ending in the middle of day five.

For cut-off JSON from structured outputs on the Claude API, the fix is to retry with a higher `max_tokens`. The SDK spelling varies: `maxTokens` in Java and PHP, `MaxTokens` in C# and Go.

The visible itinerary is not the only thing that uses the limit. Thinking tokens count toward it, and thinking is on by default for many models. Output that the response never returns can count as well. The guideline is to leave room for about twice the expected output, with thinking included in that estimate. If itinerary plus thinking is expected to take 2,000 tokens, about 4,000 is a suitable value.